**Q: Claude just finished customizing the Legal plugin's /brief skill for my team and I saved it. How can I tell it works properly before I lean on it for a live question?**

Give it a test you can grade yourself. In Claude Cowork, run the customized `/brief` skill on a question whose answer you already know, such as one about a review you wrote and remember well. Then check the citations, since the skill attaches one to every claim it makes. Because you know the right conclusion, you can see where the brief departs from it. If anything is off, tell Claude to fix what it got wrong.